Subagents in the Claude Agent SDK are workers that a lead agent spawns, with Claude acting as the orchestrator. Claude decides turn by turn what to delegate. Because the choice is made that way, nothing guarantees three things: that every piece gets delegated, that the results are combined at the end, or that anything is verified. A dynamic workflow, in which a script decides what runs, is the alternative when verification has to be enforced by structure.